MGT Quoting, the Claude marketplace plugin for quoting MGT small-business commercial insurance, lets a licensed agent revise a quote by talking to Claude. The agent can change limits, coverages, or business details in conversation. After such a change, Claude re-validates the quote and re-rates it, meaning the quote is checked again and priced again.